`chatSessionRetentionDays`, `taskSessionRetentionDays` and `codeSessionRetentionDays` are the three retention periods in Claude Desktop's managed configuration, covering chats, tasks and Code sessions. Each applies only in third-party mode and accepts 1 to 3,650 days. To exempt particular people from session deletion, an administrator sets all three periods to 3650 days, the top of the range, in the configuration that those people receive.